Midnight in an office outside UTC is not the moment that a date denotes in Claude Code usage reports. Every date there is a UTC date. To request a day, write it as year, month, and day in YYYY-MM-DD format, for example `2025-09-08`, which is read as UTC midnight for that day. The string goes in `starting_at`, the one required parameter of the Claude Code Analytics API.